Identity compromises caught and remediated before attackers reached business data made up the largest share, 36%, of nearly 10,000 escalated incidents over 12 months of production. Incidents blocked before execution accounted for 31%, failed attack attempts for 18%, and device compromises for 14%; in that last group the security operations center (SOC) spotted the activity, isolated the host, and drove remediation. A Claude customer case study gives this breakdown for more than 1,400 customers of eSentire, the managed detection and response provider.